Gating a GitHub merge on Claude's Code Review can't rely on counts alone, because the `Claude Code Review` check run drops its line of JSON severity counts when it keeps an earlier result with Important findings still open. The script should fail first on that case, recognizable by a title beginning `Code review not repeated`. Next, it lets the job pass, counts unread, if the title finishes with `no new changes`. Only then does it fail on a `normal` (Important) count above zero. The GitHub CLI gets the title from the `output.title` field:

```bash
gh api repos/OWNER/REPO/check-runs/CHECK_RUN_ID --jq .output.title
```